**Any way to audit when someone just looked at a group?**

Anthropic's Compliance API records views as well as changes. Query `GET /v1/compliance/activities` and look for activities whose `type` is `group_viewed`; each one means that a group was viewed. The `group_id` field gives the tagged ID of the group that was viewed, and the activity also includes an `actor`. To narrow the feed to these events, pass the type as a filter:

```
GET /v1/compliance/activities?activity_types[]=group_viewed
```

Results are paginated, and a page may contain fewer than `limit` items while `has_more` is `true`, so continue requesting pages until `has_more` is `false`.